Keeping to a tight budget for a family reunion trip, Samir has been caught before by fees added at checkout and by fares that rose while he was paying. He asks when his card would be charged and whether the number could move without his knowledge.

LetsFG, the flight and hotel booking plugin in the Claude marketplace, makes three statements on this. The price shown is the total the user pays. The card is charged only once the booking is confirmed. If a price changes, LetsFG asks first. Under those terms, Samir's card is not charged while the booking is still pending, and a higher fare would come back to him as a question before anything is bought at the new price.